A greenhouse-monitoring startup moved its assistant from hand-written Claude API calls to the Agent SDK. The lead developer still has her old checklist of speed adjustments and can't find where half of them would go. Which latency levers, the changes that shorten a wait, are open to a Claude application depends on the platform it runs on. Frameworks such as the Agent SDK and Managed Agents also set many levers themselves, so her own code doesn't control all of them.

She sorts the checklist by first noting the platform and the framework, then marking which levers the application's code controls and which the framework sets. Effort goes to the first group. A task gets shorter through fewer calls, a shorter time to first token, fewer output tokens, faster output or less time outside the model, and she measures each change that is within her reach.